**Doesn't the hill-climbing loop just crown whichever round has the top headline score? My boss cares about the bill too.**

It picks the best round against a `goal`, not blindly against the headline metric. When improving a Claude app on a fixed eval (`/claude-api hillclimb`), `goal` in `_state.json` names what to optimize, in which direction, and what must hold. To lift the pass rate with cost held:

```json
{ "goal": {"target": "pass", "direction": "higher", "hold": ["cost_usd"]},
  "metrics": [{"id": "pass", "kind": "binary", "label": "Pass"}],
  "perf_fields": [{"id": "cost_usd", "label": "Cost", "unit": "$"}] }
```

Note how the names line up in this excerpt: `pass` is the id of an entry in `metrics`, and the held `cost_usd` is the id of an entry in `perf_fields`.